**`grade_browsecomp`**

`grade_browsecomp` is the Python helper that the Claude Cookbook agentic search harness uses to score BrowseComp answers. A judge model replies with one letter: A for correct, B for incorrect, C for abstain. Accuracy is the fraction of "A" verdicts. The helper takes the Anthropic client, the grader model, the question and the response text from the harness's `sample()` loop. It returns `example_id`, `extracted_answer`, `grader_letter` and `accuracy`.

```python
from utils.agentic_search import grade_browsecomp

bc_grade = grade_browsecomp(client, GRADER_MODEL, SAMPLE_QUESTIONS[0], result["text"])
print(bc_grade)
```